An identity engineer sees `AADSTS7000218`, "request body must contain client_assertion or client_secret", when staff try to connect Claude to Microsoft 365. His first thought is to generate a secret and find somewhere to paste it.

The actual fix is a setting on the app registration. The local Microsoft 365 connector in Claude Desktop on 3P signs in through the local-mode app, a public client app registered in Microsoft Entra for this connector. The error appears when **Allow public client flows** is set to No on that registration. Token requests made through the OS identity broker, the sign-in with the system account picker, are then classified as confidential. He opens the local-mode app registration and sets **Allow public client flows** to **Yes**.